**`memory_path_conflict_error` although I created nothing**

*I assumed this error only came from creating duplicates. My tool just moved `/drafts/faq.md` to `/faq.md` in a Claude Managed Agents memory store and got it anyway.*

That assumption covers only half the cases. The `409` `memory_path_conflict_error` means a path in the store is already occupied, and two operations under `client.beta.memory_stores.memories` return it. The first is `memories.create` aimed at a taken `path`, where the error includes `conflicting_memory_id`. The second is `memories.update` renaming a memory onto a taken path, which is what happened to you: another memory already lives at `/faq.md`. Choose a free destination, or move or delete the existing memory before retrying. Memory stores are a public beta feature under the `agent-memory-2026-07-22` header, which the SDK adds to these calls itself.